A device-management script that reads the progress of Claude Desktop's migration to Claude Enterprise meets values like `skills`, `plugins`, `extensions`, `memory`, `scheduledTasks`, `projects`, and `sessions`. These are examples of Claude's names for the migration steps, and the set can include others. In `history-import-status.json`, available from Claude Desktop 4.16336.0, they show up in two places: steps not yet run go in `pending`, and steps that migrated only part of what they found go in `gaps`.